A podcast transcription service set up its pipeline's access to Claude in a staging workspace. Launch is near, the same pipeline must now work in production, and the developer is about to clone the configuration.

On Claude Platform, the existing Workload Identity Federation (WIF) federation rule can be extended. A rule (`fdrl_...`) binds an identity provider to a service account, and its workspaces subresource in the Admin API controls where it can mint tokens. Using an `org:admin` OAuth token, the developer calls:

- `GET /v1/organizations/federation_rules/{rule_id}/workspaces` to list the workspaces. The response is the full set, without pagination.
- `POST` on the same path to add a workspace after creation.
- `DELETE /v1/organizations/federation_rules/{rule_id}/workspaces/{workspace_id}` to remove one.

The service account, the non-human identity that the tokens act as, must also be a member of a workspace before federated tokens can act in it.